**Questions and answers: building an ongoing case practice routine with Claude**

*Where should the work from many consulting practice cases be kept?*
In a Claude Project. Creating one called "Case Practice", for instance, and storing everything there makes it possible to compare cases with each other and see progress over time.

*Can Claude's feedback reflect earlier practice?*
With Memory in Projects, it can. Claude is then able to remember and track the learner's level of understanding and target its feedback accordingly, for example by pointing out which concepts or frameworks the learner often struggles with.

*How does a learner get variety?*
Claude can generate cases of different types, among them profitability cases, market entry, growth strategy and pricing cases. Working across types brings exposure to different patterns and frameworks.

*What guidance does Claude give for an individual case?*
In Claude Academy's example, where the user uploads a case and asks which questions to focus on, Claude writes a practice guide with two lists. The key questions include what is driving the current profitability issue, to be quantified with the data, and which business segment offers the best growth opportunity. The analyses to complete are a profitability breakdown by product line, customer segment economics that compare customer acquisition cost (CAC) with lifetime value (LTV) for each segment, competitive positioning based on the extracted market data, and growth scenario modeling, in which the learner adjusts assumptions and observes the impact.